**Headers in the Google Cloud (Anthropic managed) Create Workspace example**

The curl example for the Claude API's Create Workspace endpoint on Google Cloud (Anthropic managed) sends three headers:

```bash
-H 'Content-Type: application/json' \
-H 'anthropic-version: 2026-10-21' \
-H "Authorization: Bearer $(gcloud auth application-default print-access-token)"
```

`Content-Type` marks the request body as JSON. `anthropic-version` is set to `2026-10-21`. `Authorization` uses the `Bearer` scheme with the token that `gcloud auth application-default print-access-token` prints. These headers accompany a POST request to the host `claude.googleapis.com` that adds a Workspace to the organization.